One sitting is enough to get Claude working as a teammate in a Slack channel, Anthropic says, and the setup is done from settings. That claim concerns Claude Tag and comes from the description of the webinar "Claude Tag on-call: A new teammate in your incident channel." Among the agenda items were a setup walkthrough at the end and the question of what admins control.